**Q: We run Claude Sonnet 4.6 and Claude Haiku 4.5 in production. Will upgrading both raise our per-token price?**

The listed base prices go down. All figures here are per MTok (million tokens), input / output.

For Sonnet, Claude Sonnet 4.6 costs $3 / $15, the same as Sonnet 4.5 and Sonnet 4, which are retired except on certain cloud platforms. Claude Sonnet 5.6, 5.5 and 5 each cost $2 / $10.

For Haiku, Claude Haiku 4.5 costs $1 / $5. Claude Haiku 5.5 starts from $0.10 for input and from $0.50 for output. Note the word "from": those are starting prices, so confirm the rate for your workload on the pricing page before you put a single figure into a forecast.